A platform engineer named Wen maintains the script that sets up laptops for new hires. The script installs a Claude Code plugin, but the plugin has options that someone still has to fill in, and Wen cannot tell from the shell which ones are blank.

The command that fits is `claude plugin configure`, which Claude Code 2.1.285 added on September 29, 2026. It does two jobs. Given a plugin's name, it shows that plugin's options and which of them are unset. With `--values-stdin`, it saves new values read from standard input.

```bash
claude plugin configure <plugin>
claude plugin configure <plugin> --values-stdin
```

Wen runs the first line to see what is missing. The setup script then pipes its values into the second line, which saves them without a person typing them in.